When you already have the complete address `https://example-resource.services.ai.azure.com/anthropic/` for Claude on Microsoft Foundry, the Anthropic SDK's Foundry client can use it as is, together with your API key. The parameter for a full address is `base_url`. Setting it means leaving out `resource`, since the two cannot be combined. The `resource` route works the other way: you give only the name, and the SDK fills it into `https://{resource}.services.ai.azure.com/anthropic/`.